**Missing values or uncited fields in Claude extraction results**

A requested field can come back empty, or come back with a value that has no supporting reference, when an application extracts "field: value" lines through the Claude API citations feature. The API makes no promise that every field is filled, and none that every value is cited. Asking for `grass_color` and `sky_color`, for instance, does not ensure two cited values. After parsing the lines, the application's own code should verify that all fields have both a value and one or more entries from a `citations` array.